Claude Fable 5.2's schema complexity limits for structured outputs are lower than Claude Opus 5.6's. One example is strict tools: Claude Fable 5.2 allows 20 where Claude Opus 5.6 allows 256. A request over any limit returns a 400 error, so check requests against the lower limits before migrating. Fallback settings need review as well. If `claude-opus-5-5` is named as a fallback model, replace it with one of Claude Fable 5.2's permitted fallback targets.